**Checking Google Cloud restrictions ahead of an EFS rollout**

A conversation with the Anthropic account team comes first for some companies planning to serve Claude to end customers with Enterprise Frontier Safeguards (EFS). The Google Cloud account team can assist as well. The reason is that setup of this beta feature on Claude Models on Google Cloud (Google managed) can be blocked by controls the company already runs in Google Cloud. Using just one of them is enough to warrant the talk. The two controls are domain-restricted sharing and VPC Service Controls.